The UK tax prep features of the Dext connector for Claude cover four areas. They provide VAT return summaries with tax-code breakdowns, Corporation Tax estimates for an accounting period, P11D requirement checks, and the assets that are eligible for Annual Investment Allowance. The connector is read-only, so it supplies this preparatory information to accounting and bookkeeping firms without filing any returns.